An e-learning company adapts Anthropic's Python async tool loop tutorial for the Claude Messages API into a course link checker. The first run ends with no report, just the line `Claude stopped early: max_tokens`. A later run exits with a 400 error.

The first symptom comes from the loop itself, which ends on any stop reason other than `tool_use` or `end_turn`. The fix is to raise `max_tokens` in the request and run the program again. The tutorial starts at 1024:

```python
response = client.messages.create(
    model="claude-opus-5-6",
    max_tokens=1024,
    tools=tools,
    messages=messages,
)
```

The 400 error is a separate matter. Its message is the thing to read and to look up among the documented async tool errors.